Three situations produce `program_error` as the `result.error.type` of a dynamic workflow run in Claude Managed Agents (beta). The workflow's code failed, or the workflow let a failure on one of its threads (or in creating one) end the run, or it broke a rule for workflows that is not a limit. Limits are reported under other types: `timeout_error` for the run's lifetime, `thread_limit_error` for its thread limit, and `unknown_error` for the server's further limits on a workflow.